**Q: Our CFO can't get into the Claude analytics dashboard. How do I get a chart from analytics chat to her?**

Download it and send her the file. When Claude returns a chart in analytics chat, hover over the chart and click to download it. The exported file can be shared with stakeholders who don't have access to the analytics dashboard, so your CFO doesn't need dashboard permissions to see it. You do need them yourself: analytics chat is available on the Enterprise plan and requires the same permissions as the rest of the analytics dashboard. For example, ask "Break down spend by model," then export the resulting chart.